**The suspicious sandbox is stopped and its work item too. Am I finished, or do I really have to rotate keys on our self-hosted Claude Managed Agents server?**

Credentials are the remaining step. Every credential that the sandbox was able to read should be revoked and replaced with a new one. A typical example is the environment key used by a worker that polls for work.

Pay particular attention to the server API key. Code in possession of that key can unpause agents, which would undo the pause you put on the session's agent before stopping the sandbox. Go through what the sandbox could read, and revoke and replace each item on that list.